**I'm new to Anthropic's claude-for-legal repo and just finished the intake questions for a payment demand in the litigation-legal plugin. What happens next, and how do I get to an actual letter?**

Once the intake is saved, the `demand-intake` skill has Claude hand you off to drafting with this message:

> Intake saved. When ready: `/litigation-legal:demand-draft [slug]`

That command runs `demand-draft`, a separate skill in the same plugin, which reads the `intake.md` file that intake produced. The `[slug]` is the short identifier generated for your demand, in the form `[type]-[counterparty-short]-[yyyy-mm]`, and it also names the folder holding the intake file. The words "When ready" leave the timing to you: the handoff points to the drafting command, and you run it when you choose.